A developer adding Claude to a Java survey analysis tool steps through the SDK in a debugger and sees that values are wrapped in another type. She expected bare strings and numbers, and she wonders whether to copy everything into simple objects of her own. She also cares about telling a missing field from one sent as null.

The wrapper is `JsonField<T>`, which the Anthropic Java SDK uses to represent fields in place of plain `T`. It enables three things:

* Undocumented Claude API functionality can be used.
* The API response is validated lazily against the expected shape.
* An absent value is represented differently from an explicitly null value.

The third point answers her concern: the SDK's field representation already separates "not present" from "present and null". Any plain copy she builds would have to preserve that difference itself.